**I've been skimming Anthropic's knowledge-work plugins and want to check that I have this one straight. The idea behind Enterprise Search is that I ask once and it looks across all my company's connected tools, instead of me picking one tool at a time, right?**

Yes, that matches the philosophy stated in the Enterprise Search plugin's README in the anthropics/knowledge-work-plugins repository. The plugin treats all of a company's tools as one searchable knowledge base, which the README sums up as "One query, all sources, synthesized results." A single question goes out to every connected source, such as email, chat, documents and wikis, and Claude synthesizes the findings into one answer with source attribution. The README's argument for this design is that a company's knowledge shouldn't be locked in silos and that users should be able to search everything at once.